Hobbyists who find a 3D-printing quote service inside Claude often have no account with it yet, and the developer would like them to get one right as they add the connector.

Sign-up from your connector is built for this moment. People who add the connector see a dialog box in Claude that offers **Continue with Claude**. Writing the server code doesn't activate it: the dialog box stays off for a listing until the developer asks Anthropic to turn it on, and Anthropic reviews the connector before doing so.

Its maturity matters for planning. The feature is part of Signing in with Claude, a Beta Service, meaning prerelease software provided under the developer's agreement with Anthropic and the Service Specific Terms. Endpoints, parameters and behavior can change while the beta lasts, and the service might not be suitable for production use.